`CreateInference`, `CountTokens`, `ListModels` and `GetModel` are IAM actions on Claude Platform on AWS that each authorize a single route:

```text
CreateInference  POST /v1/messages
CountTokens      POST /v1/messages/count_tokens
ListModels       GET /v1/models
GetModel         GET /v1/models/{id}
```

The first permits creating a message, and the second permits token counting under an action of its own. The two model actions split lookups between the full list and one model addressed by its ID. All four belong to the `aws-external-anthropic` namespace.